**Report checklist for project tags**

A project tag (beta, managed through the Claude Admin API) can show up in a report with its previous value or with no value. When the tag was changed recently, check the report again later. When it wasn't, consider these causes:

* The usage came before the tag was set.
* The usage has no project.
* The project was upgraded.